**Timeline: the Epilepsy Foundation's work with Claude, as told by David-Alexandre Jost**

Jost is Chief Technology and Innovations Officer of the Epilepsy Foundation, whose Claude-powered epilepsy assistant is called Sage. The times below are the ones he gave in his Q&A with Anthropic.

**Early on.** The Foundation chose to have authoritative content from the start, since scared people seeking a cure or treatment land on unchecked forums and sites. The editorial board and marketing team approve everything before it is published on epilepsy.com. Jost said this is why Sage could be grounded in that knowledge base, which distinguishes it from any AI chatbot that someone simply prompts.

**About six months of daily use.** Jost said Claude had the context of how he discusses Sage's technical pieces and strategy by the time he wrote an AWS Imagine grant submission. It took one day. "Without Claude, I would have likely had to spend 4x as much time on this grant," he said.

**About six weeks of reports.** His weekly Claude Opus report on Sage conversations had improved with each run, partly through his feedback on which conversations to focus on. It surfaced great stories to share with the team and prompt-side problems where a guardrail needed tightening.

**At the interview.** The internal Claude rollout was a trial of organization-wide adoption, with IT governance already in place. An abstract had just gone to the American Epilepsy Society.

**Planned or hoped for.** The Foundation planned to use courses for nonprofits and to teach core and development teams to build and share context in Projects. If the abstract was accepted, a December panel would cover empathy in chatbots like Sage and grounding in owned, editorially reviewed content. Jost also hoped to join another conference's panel on auditing a chatbot's iterative improvement with observability.